**I heard the Claude API caches code execution and web fetch results for you. My requests don't set any caching, so am I getting that for free?**

You aren't. The automatic behavior applies only when the request already has at least one `cache_control` marker; requests without prompt caching get no automatic breakpoint.

Once you have a marker such as `"cache_control": {"type": "ephemeral"}` in the request, it works like this. When Claude uses a server tool, such as web search, web fetch or code execution, the API places a cache breakpoint on the server tool result before running the next iteration of the agentic loop. Later iterations within that same request then read the growing prefix from cache instead of reprocessing it.